Beyond the prompt written for a single task, a person delegating multi-step work to Claude may want it to have standing context, meaning background that stays in place. Claude Cowork, where Claude reads, edits, and produces outputs from files and apps, accepts that kind of context through two features: global instructions and projects.